**Ruby backend: where should the browser agent code live?**

*Most of our services are Ruby, with a little Python. I want Claude to drive a browser through Anthropic's SDK helper classes. Which codebase gets this?*

Put it in Python. Anthropic offers the browser toolset class and the computer toolset class in two SDKs, Python and TypeScript, and both classes are in beta. The browser toolset runs the browser use tool from your SDK code, and the computer toolset does the same for the computer use tool. In either case the environment comes from you: you supply the browser or the desktop, along with a driver, which is the component that operates it. Keep the beta status in mind when you plan the project.